**Plain-words requests in `/code-review ultra`**

`/code-review ultra`, which starts ultrareview (Claude Code's research preview cloud code review), accepts a description of your work in ordinary language:

```text
/code-review ultra check my auth changes
```

The description doesn't narrow or change the scope. Ultrareview examines your current branch exactly as it would with no argument. Claude saves the text as a note, which appears in the launch dialog you confirm before the review starts, and it connects the findings to that note once they arrive.